**Do the betas with "server-side fallback" in their names have anything to do with the credit token on a Claude refusal, or are they unrelated?**

They're related. Both `server-side-fallback-2026-07-01` and `server-side-fallback-2026-06-01` meet the beta header requirement for fallback credit, the Messages API feature in which a refusal's token lowers the bill for a retry on another model.

Their reach is narrower than that of the `fallback-credit-` headers, though. The two server-side fallback headers are listed for four platforms only:

- Claude API
- Claude Platform on AWS
- Claude Models on Google Cloud (Anthropic managed)
- Microsoft Foundry

Code that runs against Amazon Bedrock, Amazon Bedrock (bedrock-runtime) or Claude Models on Google Cloud (Google managed) should use `fallback-credit-2026-07-01` or `fallback-credit-2026-06-01` instead.